A build engineer is scripting the compatibility check for Anthropic's Terraform provider. Her CI machine puts scratch files in a deeply nested directory, and she needs to know which options exist and whether that location is suitable.

`tfcompat`, in the anthropics/terraform-provider-anthropic repository, has two forms:

```
tfcompat [-json] [-terraform PATH] [-work DIR] [-seeds FILE] OLD NEW
tfcompat serve CHECKOUT
```

The first form compares a provider built from checkout OLD with one built from checkout NEW, and accepts the optional flags `-json`, `-terraform`, `-work` and `-seeds`. The second form takes a single checkout and is used when reproducing a finding by hand.

Her nested directory is a risk for `-work`. That path should be kept short, because the Unix sockets in it must stay under about 100 bytes. She chooses a short directory path instead.